**Briefing: the "Move chats into projects" beta in Claude**

On Dec 14, 2026, Anthropic added an entry titled "Move chats into projects" to the Claude changelog, its dated record of product changes on claude.com. The entry carries a Beta label, and its announcement is a single sentence: "You can now move your own chats into your private projects, in beta on Pro, Max, and Ultra plans."

That sentence describes both what moves and where it goes. The chats are the user's own, and the destination is one of that user's private projects. It also names the three plans on which the beta was announced, which are Pro, Max, and Ultra.

Anthropic classified the entry with three labels:

| Label | Value |
|---|---|
| Product | Claude |
| Feature | Projects |
| Account type | Individual |

Read together, the labels place the change inside the Projects feature of the Claude product and list it for the Individual account type. Anyone describing the release accurately should keep its status attached to it: as of the Dec 14, 2026 announcement, moving chats into projects was a beta capability. The entry's address is https://claude.com/changelog/move-chats-into-projects.